**We're drafting a cleanup policy for unused agents. Is archiving a helper subagent as risky for our schedules as archiving the top-level agent?**

The top-level agent is the riskier one. For a Claude Managed Agents scheduled deployment (beta), the two cases end differently.

Archive a subagent that the deployment's agent uses, and the next trigger records a failed run with `agent_archived_error` and pauses the deployment. That is recoverable: remove or replace the subagent in the agent, update the deployment with the same agent ID, and unpause.

Archive the deployment's own agent, and the deployment is archived in the same operation. Archiving is terminal, so the deployment can't be modified again and creates no further sessions. No deployment run is recorded either, so the run history shows no failure for it.